A bakery owner has spent three weeks working out recipe costs with a Claude-powered pricing assistant, and the developer wants to swap the oldest turns for a short recap. The app uses a message thread, a beta Messages API feature that keeps the conversation on the server (header `message-threads-2026-08-12` on every request).

That swap can't happen in place. A message thread is append-only, so its earlier turns can't be replaced with a summary. The `compaction` parameter isn't an option either, since a request with `thread` that sets it returns a 400.

Compact by starting over. Write the summary in your own code, then send it as an ordinary message in a new create request that includes `system` and `tools` again:

```json
{
  "thread": {"type": "create"},
  "messages": [{"role": "user", "content": "Summary so far: <your summary>"}]
}
```

The fragment omits `system` and `tools` for brevity. Later requests continue from this new response's `id`.